**Q: Last I checked, Haiku 4.5 was the fast, cheap Claude. Is that still the one to reach for when someone asks for "the latest Haiku"?**

Not anymore. The current Haiku is Claude Haiku 5.5, model ID `claude-haiku-5-5`. That ID covers "haiku", "haiku 5.5", a request for a "fast" or "cheap" Claude model, and any attribute phrasing such as "newest haiku" or "latest haiku". It is the low-cost model for high-volume, latency-sensitive work like routing, extraction and sub-agent tasks. Check your code before swapping the ID, since Haiku 5.5 breaks some patterns written for Haiku 4.5. For example, `budget_tokens`, non-default sampling parameters (on API version `2026-10-21`, any value) and assistant prefill each return a 400 on Claude Haiku 5.5.